A program-integrity analyst at a Medicaid payer opens the summary dashboard after a claims sweep and finds that none of the provider rows link to a detailed referral. She had rendered the dashboard before anything else.

The fraud-detection skill in Anthropic's anthropics/healthcare GitHub repository tells Claude to render deliverables in a fixed order to avoid this. The per-provider packets come first, because the dashboard only links a provider row to its packet if that packet file already exists. The dashboard comes second and the spreadsheet last. `FRAUD_OUT_DIR`, the run directory, does not persist across separate Bash calls, so it is re-exported at the top:

```bash
export FRAUD_OUT_DIR="<abs path from step 3>"
node "${CLAUDE_PLUGIN_ROOT}/skills/fraud-detection/scripts/render-packet.js" --all
node "${CLAUDE_PLUGIN_ROOT}/skills/fraud-detection/scripts/render-dashboard.js"
node "${CLAUDE_PLUGIN_ROOT}/skills/fraud-detection/scripts/render-xlsx.js"
```

The placeholder stands for the absolute path printed when the run directory was created.